**Runbook: submitting, monitoring, and turning off connector sign-up**

Sign-up from your connector shows people a **Continue with Claude** dialog box when they add your connector in Claude. It remains off until you request it and Anthropic has reviewed the connector. It belongs to signing in with Claude on Claude Platform, a prerelease Beta Service governed by your agreement with Anthropic and the Service Specific Terms. Endpoints, parameters, and behavior can change, and it might not suit production use.

**Submit.** Confirm that the live server's OAuth app is **Active**, is open to any Claude user, and has no other review open. Make the Claude sign-in button on your login page visible to all visitors, since new sign-ups need it to get back in. In the Claude Console's default workspace, open the app's **Settings** tab and click **Submit for review** under **Connectors**. Select up to 10 connectors whose servers use the app's client ID, and click **Submit for review**.

**Monitor.** No result email is sent, so check the **Sign-up with Claude** column in the connector's row.

| Status | Meaning | Action |
| --- | --- | --- |
| **Test link only** | Only the test page shows the dialog box. | If already submitted, don't resubmit: an approved connector reads this way until the dialog box is on. Ask Anthropic support about approval. |
| **In review** | Anthropic is reviewing. | Wait. |
| **Live** | Users get the dialog box within about 2 hours. | Test from your listing as soon as it appears. |
| **Not approved** | The review didn't approve the connector. | Ask Anthropic support why. You can request review again. |

**Turn off.** Contact Anthropic support, and allow about 2 hours for the change.